Priya runs IT for a small architecture firm, and her partners have asked whether staff can be limited to using Claude only from the studio's network. Before she spends time collecting network addresses, she needs to know whether the firm's plan can do this at all.

The feature she is asking about is IP allowlisting, which lets administrators control which IP addresses can access Claude through their organization. It is available for Enterprise plans only. If the firm is on any other Claude plan, the feature isn't available to it. If the firm does have a Claude Enterprise plan, Priya's next step is to compile the firm's address ranges in CIDR form, such as `10.0.0.0/8`, and share them with the firm's Anthropic Contact or the Anthropic Support team.